Wix, Airwallex, and MYOB are described in partner statements on Claude for Small Business. Wix brings its website builder and business platform so users can build a site and manage their business where they already work. Airwallex lets an owner use simple prompts to accept payments, convert currencies to pay global suppliers, and manage cash flow. MYOB helps ground the insights and actions businesses receive in their financial and operational records, with the stated result being more relevant guidance for Australian and New Zealand businesses.